Before a script can delete an organization-owned Plugin's installation setting in a Claude Enterprise organization, it needs the right credential. The accepted one is an Admin API key, and the key must carry the `write:plugins` scope. That requirement holds whether the script clears the organization-wide setting or one RBAC Group's setting, since both go through the same Claude API endpoint, Remove Plugin Installation Setting.